**Q: matter-workspace subcommands in ai-governance-legal?**

There are five. The skill ships in the ai-governance-legal plugin of Anthropic's claude-for-legal repository, and its argument hint is `<new | list | switch | close | none> [slug]`, where the slug is the matter's short name.

```
/ai-governance-legal:matter-workspace new <slug>
/ai-governance-legal:matter-workspace list
/ai-governance-legal:matter-workspace switch <slug>
/ai-governance-legal:matter-workspace close <slug>
/ai-governance-legal:matter-workspace none
```

`new` creates a workspace for one client or engagement, runs a short intake and writes `matter.md`. `list` shows the matters with their status and a flag on the active one. `switch` sets which matter is active. `close` archives a matter. `none` detaches from whatever matter is active so that work proceeds at practice level only.